A new investigation matter may turn out to share its slug, the matter's short identifier, with one that already exists. In that case Claude is supposed to give a warning before anything is overwritten. The rule applies in the Employment Counsel plugin (`employment-legal`) of Anthropic's claude-for-legal repository, and it is one of the instructions in the `investigation-open` skill, which opens internal investigation matters.